Kenji maintains a payments library and wonders who decides where an automated fix gets proposed: the model, or code that he can read.

In the Sentry autofix quickstart (anthropics/claude-quickstarts), the host server opens the pull request, not the agent. After pushing its branch, the agent calls the `open_pull_request` custom tool. The host receives this as an `agent.custom_tool_use` event carrying `branch`, `title` and `body`. It then calls the GitHub REST API with its own token, picks the repository and base itself, and writes the line that links the Sentry issue, such as "Fixes SHOP-1A". The answer goes back to the Claude Managed Agents session as a `user.custom_tool_result` holding either the PR URL or an error.

So the agent supplies the branch, title and body, while the token, target repository, base and "Fixes" line stay with Kenji's server.